**Q: Quick prototype in Python. I have a Bedrock bearer token in an env var. What's the least setup to get a reply from Claude Sonnet 5?**

The everyday `Anthropic` client will do. Give it `https://bedrock-mantle.{region}.api.aws/anthropic` as `base_url`, with your region filled in, and hand over the bearer token as `api_key`. No Bedrock Mantle client is needed to reach Claude in Amazon Bedrock this way.

```python
import os
from anthropic import Anthropic

client = Anthropic(
    base_url="https://bedrock-mantle.us-east-1.api.aws/anthropic",
    api_key=os.environ["AWS_BEARER_TOKEN_BEDROCK"],
)

message = client.messages.create(
    model="anthropic.claude-sonnet-5",
    max_tokens=1024,
    messages=[{"role": "user", "content": "Hello, Claude"}],
)
```

One limit applies: this route works with bearer tokens alone. If the prototype later needs AWS SigV4 request signing, switch to `AnthropicBedrockMantle`.